**Q: My app gets result messages that the user never asked for, apparently follow-ups triggered by task notifications. How do I tell those apart from answers to real prompts?**

Read the `origin` field on the result. Version 0.2.126 of the Claude Agent SDK for TypeScript added `origin` to result messages, covering both `SDKResultSuccess` and `SDKResultError`.

The field forwards the `SDKMessageOrigin` of the message that triggered the result. With it, a consumer can distinguish a user-prompted result from a `task-notification` followup. Since successes and errors both carry `origin`, the same check works whether the turn succeeded or failed. It requires version 0.2.126 or later of the TypeScript SDK.